**Getting the nesting right**

Jonas, a freelance web developer on a Mac, has a working `osascript` one-liner that pops up an alert. He wants Claude Code to run it when Claude is waiting for him, but he doesn't know how to lay out the configuration.

This is a Claude Code hook, a shell command tied to a lifecycle event, and it goes in a settings file such as `~/.claude/settings.json`. Inside the `hooks` object, every event name is a key whose value is an array. Each entry in that array has a `matcher` plus its own `hooks` array of objects with `type` and `command`. The macOS version for the `Notification` event is:

```json
{
  "hooks": {
    "Notification": [
      {
        "matcher": "",
        "hooks": [
          {
            "type": "command",
            "command": "osascript -e 'display notification \"Claude Code needs your attention\" with title \"Claude Code\"'"
          }
        ]
      }
    ]
  }
}
```

The empty `matcher` makes it fire on all notification types.